**Q: Our install commands get really long. Can the confirmation popup in our MCP client just show the first line with an ellipsis?**

Not under SEP-1024. That Model Context Protocol (MCP) proposal, created on 2025-07-22, says a client supporting one-click local server configuration MUST display a clear consent dialog before it executes any command to install or configure a local MCP server. The dialog has to contain three things:

- the exact command to be executed, with no truncation
- every argument and parameter
- a clear warning that the operation may be potentially dangerous

An ellipsis would break the no-truncation rule, so the dialog needs room for the whole command. SEP-1024 is a historical record, and the current MCP specification is the authority on requirements.